**Marketing person here, not much of a coder! We want Claude to write a launch announcement without inventing features our product doesn't have. What do I put in the prompt?**

Ask for a draft built only from your documents, followed by a claim-by-claim check. Here is the pattern for a product press release:

```text
Draft a press release for our new cybersecurity product, AcmeSecurity Pro, using only information from these product briefs and market reports.
<documents>
{{DOCUMENTS}}
</documents>

After drafting, review each claim in your press release. For each claim, find a direct quote from the documents that supports it. If you can't find a supporting quote for a claim, remove that claim from the press release and mark where it was removed with empty [] brackets.
```

`{{DOCUMENTS}}` stands for your own material. Each empty [] marks a spot where an unsupported claim was deleted. The check cuts made-up content significantly but not completely, so verify the important statements before publishing.